A missing server certificate Secret, or a missing key inside it, is the cause to look for when a new Claude Enterprise MCP tunnel pod on Helm sits at `Init:0/1`. The repair is a new setup run or a recreated `tunnel-tls`. A different Secret matters for the connect token: it needs a key called `connect-token` and must be the one named in `tunnel.connectTokenSecret`. Verify that when the new pod's status is `CreateContainerConfigError`.